**Choosing the signal that pages someone**

An event-catering marketplace is writing alert rules for the cloud bucket that receives safety data from its Claude-based quoting tool. The candidates are a notification email, a status field, and the arrival of fresh files.

Fresh files are the signal to use. For customer-owned storage in Enterprise Frontier Safeguards (EFS, in beta), you notice a failure by watching for new objects under `slab/`, where Sealed Safety Data arrives. Neither an email nor the bucket's status can be relied on to warn you, and the Admin API's `status.healthy` can stay `true` after the bucket stops working. On Cloud Storage, the listing uses your apply command's `bucket_name` and `organization_id`:

```bash
gcloud storage ls gs://acme-claude-retention/8a3f2c1e-5b7d-4e9a-a1c6-2f4e8d0b7c35/safeguards-data/slab/
```

When new objects stop appearing while the workspace has traffic, tell your Anthropic account team as soon as you can.